A subtitle editing service keeps a lookup table that records how long a prompt must be before it gets reused, with a separate column for each cloud it deploys to. Maintaining five columns is tedious.

For Claude prompt caching, four of them can be merged. The minimum cacheable prompt length belongs to the model and applies wherever that model is available on the Claude API, Claude Platform on AWS, Claude Models on Google Cloud (Google managed) and Claude in Microsoft Foundry. Claude Opus 4.7, for example, needs 2,048 tokens on any of these that offers it. The fifth column should stay separate: AWS operates Amazon Bedrock (`bedrock-mantle`), and its minimums, failure behavior and usage field names are found in the Bedrock prompt caching documentation. Claude Platform on AWS and Amazon Bedrock are different entries here.